The web search tool definition for a streaming Claude Messages API request is a small object with three fields: `type` set to `web_search_20250305`, `name` set to `web_search`, and `max_uses` set to `5` in this example. Placing it in the request's `tools` list lets Claude search the web while its response streams back incrementally as server-sent events.

```json
{"type": "web_search_20250305", "name": "web_search", "max_uses": 5}
```